**Disk space and mount options for a Claude Desktop SSH host**

About 1 GB of free space in your remote home directory is required before Claude Desktop can use a machine for an SSH session, and the file system holding that directory must not be mounted with `noexec`. Desktop places software there: on the first connection over SSH, it installs both Claude Code and a helper program. The install location is this folder on the remote machine:

```
~/.claude/remote/
```